**After six rounds of tuning our Claude app for cost, can I put the final round's score in the summary as our held-out result?**

Ask what that split was used for. If its score picked the winner each round, it is a selection set, even if your guide or tooling calls it "test". A holdout is data that played no part in choosing. Selections made on the data that chose them overstate the win, so the headline number in a Claude cost-reduction search should come from confirm runs that you pre-register, not from per-round selection scores. Expect shrinkage from train to holdout: a confirm result somewhat below the number you watched climb is the normal pattern. Report the confirm run's figure in the summary.